Once a draft AI usage policy exists, a user may want to settle its open choices or brief leadership. For the first, the `[review]` flags are resolved with the attorney and the draft is regenerated with those decisions. For the second, a one-page stakeholder summary tells the board or executive committee what the policy does and does not do. Both are common next steps on the practice profile's decision tree, which ends a run of policy-starter, a skill in the ai-governance-legal plugin of Anthropic's claude-for-legal repository.